# Worked example: reading three Token Weather forecasts

The Token Weather mod for Claude Code turns context-window use into a weather label in the band above the prompt. Its own test run, on a repo of five 42 KB source files, shows how a number becomes a forecast. The run used Claude Haiku 4.5, chosen because its 200k window makes the forecast change within a few turns.

After each main-loop turn the mod calls `$.session.usage()` and reads three values from `context`. The value `tokens` counts the input tokens the last response was answered over, adding uncached, cache-written and cache-read tokens together. The value `window` is the context window of the session's model, and `percent` is `tokens` over `window`.

The percentage then selects a label:

| Used | Forecast |
|---|---|
| under 25% | ☀ Clear |
| 25–49% | ☁ Cloudy |
| 50–74% | ☂ Showers |
| 75–89% | ☇ Storm |
| 90% up | ↯ Compact soon |

**Turn one** left the window 18% full. That is under 25%, so the band read ☀ Clear.

**Turn two** read four large files and reached 67%, which falls in the 50–74% range and gives ☂ Showers. The README's sample line shows such a reading as 134.4k of 200k tokens.

**Turn three** read one more file and reached 81%, inside 75–89%, so the band read ☇ Storm.

At that third reading, Claude Code's own notice said 90%. The two figures differ because the notice counts toward the auto-compact point, while Token Weather's percentage is of the full window.